**Reference card: the `agent` argument of `sessions->create` (Claude Managed Agents, PHP SDK)**

Every Managed Agents session points at an agent through the `agent` argument of `$client->beta->sessions->create`. That agent has to exist beforehand, which makes `$client->beta->agents->create()` the required first step whenever resources are created in PHP. Below, `$agent` is the object that call returned and `$environment` is an existing environment.

**Plain ID.** The shortest form names the agent and nothing else.

```php
$session = $client->beta->sessions->create(
    agent: $agent->id,
    environmentID: $environment->id,
);
```

**Typed reference with a version.** Agents are versioned, and `BetaManagedAgentsAgentParams` carries the version along with the ID.

```php
$session = $client->beta->sessions->create(
    agent: BetaManagedAgentsAgentParams::with(id: $agent->id, version: $agent->version),
    environmentID: $environment->id,
);
```

The `::with()` call above has no `type:` argument, which matches PHP SDK 1.0.0 and later. SDK versions older than 1.0.0 require `type:` on most `::with()` calls, so check the installed version before using Anthropic's PHP examples as written.

**Overrides.** An agent's `model`, `system` and `tools` are properties of the agent object. When one session needs different values, the `agent_with_overrides` form of `agent` supplies them. Their effect is limited to that session.

| What the session needs | Form of `agent` |
|---|---|
| An agent identified by ID | `$agent->id` |
| An agent at a stated version | `BetaManagedAgentsAgentParams::with(id: $agent->id, version: $agent->version)` |
| A different model, system prompt or tool list for this session only | `agent_with_overrides` |